A general counsel has five minutes between board sessions and wants the bottom line on a subpoena, without reading the scope analysis or the tables.

She can turn to the Recommendation section near the end of the triage memo that Claude writes with the subpoena-triage skill, part of the litigation-legal plugin in Anthropic's claude-for-legal repository. The template sets its length at two paragraphs and its content at five points: what to do, the objection posture, the production posture, whether outside counsel handles objections or the in-house team does, and whether to move to quash the subpoena. Those two paragraphs give her a proposal to accept or change. The same memo states that motions practice and finalizing objections require licensed counsel familiar with the forum, so a suggestion to move to quash still has to go to such counsel.